# Matching Claude batch results back to their requests

Results from a Claude Message Batch may not arrive in the order that the requests were submitted, so a result's position does not reliably show which request produced it. The developer labels each request with an ID that no other request in the same batch shares. A value such as `order_1001-summary` is valid, while one containing a space or a period fails the pattern `^[a-zA-Z0-9_-]{1,64}$`, as does anything over 64 characters. This label is the `custom_id` field of each item sent to `POST /v1/messages/batches`.